Halfway through a strategy memo, Arjun, a product manager at a pet food company, realizes that his second option has no numbers behind it. The assumptions are in the brief that Claude has just read with him in Word, and he is about to retype them into a blank spreadsheet.

He can skip the retyping with Claude for Microsoft 365, the add-in whose conversation can carry context across Word, Excel, PowerPoint and Outlook. Still in Word, he asks:

```
Build the market-sizing model behind option 2.
```

Excel opens, pulls the assumptions from the brief Claude just read in Word, and builds a multi-tab model. The model is made with formulas that Arjun can inspect, so he can trace how each figure is calculated before he quotes it in the memo.